# Sorting exercise: agent config or environment config?

Claude Managed Agents, the hosted agent product from Anthropic, takes two configurations from the developer. The **agent config** says what the agent is, and the **environment config** says where its tools run. Decide where each of these five requests belongs, then compare with the answers.

1. Switch the agent to a different model.
2. Rewrite the instructions in the system prompt.
3. Give the agent another tool and another skill.
4. Execute tools on a worker that the team operates.
5. Let a newly defined agent use the sandbox setup that an older agent already uses.

## Answers

| Request | Configuration | Reason |
|---|---|---|
| 1 | Agent config | The model is one of its four parts. |
| 2 | Agent config | The system prompt is set there too. |
| 3 | Agent config | Tools and skills complete the four parts. |
| 4 | Environment config | The environment type `self_hosted` does this. |
| 5 | Environment config | One environment config can serve several agents. |

## Notes on the answers

Requests 1 to 3 all touch the same object. The agent config holds tools, skills, model and system prompt together, and it is both versioned and reusable.

Request 4 can look like an agent setting because it concerns tools. The list of tools is part of the agent's definition, but the place where they execute is an environment matter. Choosing `self_hosted` replaces the container that Anthropic would otherwise provision with the developer's own worker.

Request 5 needs no second sandbox definition. The environment config covers the sandbox and is separate from any single agent, so the new agent reuses the existing one.